**Comparison: Enriching People and Enriching Companies with Apollo.io in Claude**

Enrichment means filling in further details about a person or a company. The Apollo.io connector for Claude offers it for both, and the two cases differ in what they return and in the conditions that the marketplace listing attaches to them.

| | People | Companies |
|---|---|---|
| Details found | Work emails and phone numbers | Industry, headcount, revenue, and funding details |
| Stated condition | Phone numbers come only where available | The lookup uses the company's website domain |
| Stated cost note | Revealing phone numbers uses additional credits | None given in the listing |

For a person, the result is contact information. A work email is the first item, and a phone number follows when one is available. A user who asks the connector to reveal phone numbers should expect that step to consume extra credits.

For a company, the result is a description of the business: the industry it operates in, how many people it employs, its revenue, and its funding. The website domain is the starting point, and the listing states that companies can be enriched one at a time or in batches.

Three enrichment tools are listed for the connector:

- `apollo_enrich_organization`
- `apollo_enrich_person`
- `apollo_bulk_enrich_people`

One of the three names refers to an organization and two refer to people. The word "bulk" appears only in `apollo_bulk_enrich_people`, while batch enrichment of companies is stated in the listing's description of what the connector does.